Manual and Auto are approval modes for Claude's built-in browser and Claude in Chrome, which run the same safety layers. In Manual, Claude asks before acting on a site for the first time, unless the user has already allowed it. In Auto, automated safety checks run before most actions. Some high-risk sites are blocked in both browsers. For users on the legacy layout, whose message box shows **Chat** and **Cowork**, Manual appears as **Manually approve** and Auto appears as **Automatically approve**.